Claude Academy content isn't available for licensing, and Anthropic doesn't provide the courses for a company to host internally. The alternative is linking: an organization is welcome to link to Claude Academy courses from its own site or learning platform. Anthropic also isn't taking on content partnerships right now, because of the number of requests it receives.